`/fireworks` is a command of the Theme examples plugin for Claude Code desktop that sets off a short show over the backdrop theme. A show also goes off when Claude says "merged", and only one show runs at a time. Two further commands control that automatic show:

```
/fireworks auto off
/fireworks auto on
```

The first turns off the show triggered by "merged" and the second turns it on again. Typing `/fireworks` still sets off a show when the automatic one is off.